# Worked Example: Splitting a User's Cost by Component and Model

An administrator on a Claude Enterprise plan wants to see what the top spenders' cost consists of. The request goes to the legacy per-user cost endpoint with an API key that has the `read:analytics` scope.

```bash
curl -G https://api.anthropic.com/v1/organizations/analytics/user_cost_report \
    -H 'anthropic-version: 2026-10-21' \
    -H "Authorization: Bearer $ANTHROPIC_API_KEY" \
    -d 'starting_at=2026-09-01T00:00:00Z' \
    -d 'group_by[]=cost_type' \
    -d 'group_by[]=model'
```

**Shape of `data`.** An ungrouped call returns one row per user, ranked by `order_by` in the `order` direction. Here the grouping breaks a user across several rows. The rows split out by `cost_type` (and likewise by `token_type`) remain adjacent and are ranked together as one unit.

**The component column.** `cost_type` now holds `tokens`, `web_search` or `code_execution`. In a response that returns the combined total, it would be null.

**The model column.** Because `model` was requested, rows can show a name such as `claude-opus-5-5`. A grouped row may still have a null model when the cost is not attributed to a specific one, as with code execution or some flat fees.

**Columns left empty.** `context_window` (`0-200k` or `200k-1M`), `inference_geo` (`global` or `us`) and `speed` (`fast` or `standard`) are all null because none was placed in `group_by[]`. Requesting them does not guarantee a value: code execution has no context-window tier, and rows with an unset region, the ones `inference_geos[]=not_available` matches, keep a null `inference_geo`.

**The request count.** `requests`, the number of API requests in a row's scope, is null throughout, since grouping by `cost_type` or `token_type` leaves the count with no per-component attribution. The administrator reads it from the ungrouped response. For sandbox or code-execution events, that number counts execution spans rather than HTTP requests, and such rows surface with `product: null`.